Once Claude has summarized a conversation at the application's request, the old messages leave the history and the assistant message from the response takes their place. Nothing inside the summary block may be edited, and its `signature` must stay with it. From that point, every Claude API request in the conversation includes one summary block, no more and no fewer, along with the beta header `compact-2026-09-04`. That block, of type `compaction`, is the output of on-demand compaction.